**Q: What goes at the top of the header file for an audio listener class in the Zoom Windows Meeting SDK? I want the includes and the namespace.**

The example `AudioEventListener.h` in the Zoom plugin's Windows Meeting SDK architecture guide has four includes, in this order: `<windows.h>`, `<cstdint>`, the SDK's `<meeting_service_components/meeting_audio_interface.h>`, and finally `<iostream>`. The two headers placed ahead of the Zoom one are therefore `<windows.h>` and `<cstdint>`. After the includes, the file declares `using namespace ZOOM_SDK_NAMESPACE;` and then defines the listener class, which derives from `IMeetingAudioCtrlEvent`.

```cpp
#pragma once
#include <windows.h>
#include <cstdint>
#include <meeting_service_components/meeting_audio_interface.h>
#include <iostream>

using namespace ZOOM_SDK_NAMESPACE;
```